**A reply without tool calls isn't always the end**

Users of a genealogy site are told that the parish-record search has started, and then they never hear back. The program quits as soon as a reply contains no tool calls.

With async tools on the Claude Messages API, a turn can end while a background call is still running. Anthropic's Python example, which uses `claude-opus-5-6`, handles this by storing the response and waiting up to 30 minutes for a running call to finish. Any late results (the final output of background calls) are sent and the loop goes around again. It exits if nothing finishes in that time, or if no call was running.

```python
MAX_IDLE_SECONDS = 1800

# inside the while True loop
if not calls:
    add_response(response.content)
    late_results = take_finished(MAX_IDLE_SECONDS)
    if not late_results:
        return
    add_results(late_results)
    continue
```

`take_finished` waits for a running call and collects final results. The two `add_` helpers write to `messages`.